Two years after building its tutoring app on a Claude Console organization, an education startup adopts Claude Enterprise (claude.ai) for its staff. Its backend developer goes looking for a second service, with its own base URL, for managing employees.

No separate API exists. Claude Enterprise user management is part of the Admin API, a single set of endpoints under `https://api.anthropic.com/v1/organizations/`. What varies is the subset that each organization type can reach:

- **Members and invites:** the same endpoints serve Claude Console and Claude Enterprise organizations.
- **Groups and custom roles:** part of the same API, but they exist only for Claude Enterprise organizations, and custom roles are read-only.

The two organization types also authenticate with different Admin API keys. For the staff organization, the developer needs an Enterprise Admin API key whose scope matches each request, such as `read:members` for listing members.